**Can my connector show a map people can interact with inside the chat?**

Our product is location data, and text answers feel flat. Would I need to build and host a second service for something visual in Claude?

**Answer:** What you're describing is an MCP App, and it doesn't take a second server. An MCP App is interactive UI, such as an interactive chart or map, that your MCP (Model Context Protocol) server renders inside a Claude conversation. You build it as part of the same MCP server that provides your tools. It is also optional, so a connector can go without one. The guide "Get started with MCP Apps" shows an example and how to build your own.